Before a courier-dispatch agent on Claude Mythos 5.1 replays an idle session's last request with no output, a home-made checker inspects it for settings that might get the replay refused. The developer is listing what to check, including a forced tool call and manually enabled thinking.

The replay is a Claude prompt cache keep-alive: the previous request re-sent with `max_tokens: 0` to refresh a 5-minute cache entry. Forced `tool_choice` and `thinking.type: "enabled"` are among the combinations rejected with `max_tokens: 0`. On Claude Fable 5.2, Claude Fable 5.1 and their Mythos counterparts, though, both settings already return 400 errors. A request that succeeded never contained them, so its keep-alive won't either.

The checker needs three cases on these models. For `stream: true`, turn streaming off for the keep-alive. For structured outputs (`output_config.format`) or a Message Batches request, skip the keep-alive and use the 1-hour cache lifetime, `"ttl": "1h"`.